A portfolio manager often reads only the first page of a research report and wants the headline numbers there at a glance. In the initiating-coverage skill of Anthropic's anthropics/financial-services repository (equity-research plugin), Task 5, Report Assembly, defines a table for that spot: Table 1, the Page 1 Summary Financials. Claude is instructed to open `[Company]_Financial_Model_[Date].xlsx` with its XLSX skill for reading Excel files and read the `Income Statement` tab. It extracts six key rows: Revenue, Gross Profit, EBITDA, Net Income, EPS (earnings per share) and FCF (free cash flow). The columns are six years: 2022A, 2023A, 2024A, 2025E, 2026E and 2027E, meaning three historical and three projected. The summary table also shows growth rates and margins, so the manager sees direction and profitability beside the raw figures.